Errors 4711, 4735 and 4741 are token failures in Zoom OAuth, as listed by the zoom-oauth skill in the partner-built Zoom plugin (anthropics/knowledge-work-plugins). Error 4711, "Refresh token invalid", means the token scopes don't match the client scopes. Error 4735, "Owner of token does not exist", means the user was removed from the account, and the fix is to re-authorize. Error 4741, "Token has been revoked", is resolved by using the most recent token from the latest authorization.